sec-default, when it matches a process started by a person's mod against remembered model calls in Claude Code, treats what follows a script's file in argv as that script's data. A gate that reads the model's command therefore passes. Some arguments do not count as a script's file: a path that starts `/dev/` or ends in `stdin` or `fd/<number>`, judged with dots and doubled slashes taken out, and whatever follows an interpreter named by an argv item that holds a line break.